Tier 3 of a case-set audit for a Claude API eval is the per-case LLM auditor, meant for sets beyond a few hundred items. Each case gets one isolated model call with a tight audit prompt. The call returns a structured verdict, and the verdicts are aggregated. For N cases the cost is roughly N cheap-model calls, so the eval's owner should be asked before it runs.